# Audit sheet: schemas, batches, and MCP servers before Claude Opus 5.6

Search your codebase for the items below before pointing it at Claude Opus 5.6. Each entry says what to look for, what to do, and which starting models it concerns. "The nine models" means Claude Opus 5.5, 5, 4.8, 4.7, 4.6, 4.5, 4.1, Claude Sonnet 5.5, and Claude Sonnet 5.

**Nonstandard schema keywords.** Look through output schemas and strict tool definitions for keywords like `nullable`, and take them out. This applies to the nine models.

**Code that assumes output always matches.** Wherever you use structured outputs or strict tools, add a path for output that fails your schema. The nine models are all affected.

**The `output_format` parameter.** Code from Claude Opus 4.5 or 4.1 replaces it with `output_config.format`. Some SDKs spell the new name differently:

| SDK | Name |
|---|---|
| Ruby | `output_config.format_` |
| Java, PHP | `outputConfig.format` |
| C#, Go | `OutputConfig.Format` |

**Batch requests.** Hold each one to 128,000 output tokens. The starting models for this step are Claude Opus 5.5, 5, 4.8, 4.7, 4.6, Claude Sonnet 5.5, and Sonnet 5.

**MCP connector use.** If the application uses the MCP (Model Context Protocol) connector, pin its MCP tool lists. Pinning is a beta feature, and the step is listed for the nine models.

**MCP server names.** Give a new name to any MCP server that the API rejects. This step also covers the nine models.